`resp.ToParam()` converts a response from `client.Beta.Messages.New` into a value that can be appended to `params.Messages`, the history on an `anthropic.BetaMessageNewParams` request. The Anthropic Go SDK relies on it for the round-trip in beta Claude API conversations, such as those using compaction or context editing. A constructor called `NewBetaAssistantMessage` is not part of the SDK.

```go
resp, err := client.Beta.Messages.New(ctx, params)
if err != nil {
    log.Fatal(err)
}
params.Messages = append(params.Messages, resp.ToParam())
```